A staff engineer at a fintech company has been migrating a large codebase by feeding Claude one folder at a time and tracking progress in a notes file. He would rather hand over the entire job and let it run to the end.

Dynamic workflows in Claude Code fit this. They let Claude run large engineering tasks, such as migrations, audits, and codebase-wide bug hunts, from start to finish in a single session. On the Claude Enterprise plan, access is a capability in custom roles named Claude Code dynamic workflows.

These runs can last for hours and use more tokens than a typical session, so his administrator may prefer to grant the capability to a senior engineering role only. It must be enabled at the organization level, and custom roles apply only to members set to "Custom."